`setup` is the component of the Claude Enterprise MCP tunnel stack that handles certificates. The stack is the set of containers that connects private Model Context Protocol (MCP) servers to claude.ai. `setup` creates the server certificate for the stack's proxy and the certificate authority (CA) that signs it, then adds the CA to the tunnel with a setup token. Unless you use your own certificates, `setup` relies on the tunnel certificate API, and that API is in beta.